A connector declared in `.mcp.json` is not necessarily working, and marking it as working would mislead users into believing something is wired up when it isn't. For that reason a declaration by itself never earns a ✓ during setup of the corporate-legal plugin in Anthropic's claude-for-legal repository. The check mark requires an MCP tool call that succeeded, while configured-but-untested connectors are shown as ⚪ with a single line explaining how to confirm them. These instructions to Claude come from the plugin's cold-start-interview skill.